Nine tool names share the prefix `perspective_`. Three of them mention conversations: `perspective_get_conversation`, `perspective_get_conversations` and `perspective_import_conversation`. The other six are `perspective_create`, `perspective_get`, `perspective_get_stats`, `perspective_get_embed_options`, `perspective_get_preview_link` and `perspective_await_job`. All of them appear in the tool list of Perspective AI, the Claude marketplace connector through which Claude designs, launches and reads AI-moderated interviews with customers.